`deletion_protection` is an optional boolean on the `anthropic_beta_skill` resource of the Anthropic Terraform provider. It controls whether Terraform refuses to destroy or replace the Claude skill, either of which deletes it. The default is `true`. Destroying or replacing the skill takes two steps: first set the argument to `false` and apply that change, then carry out the destroy or the replacement.

```terraform
deletion_protection = false
```